The Data retention page in the Claude Console (https://platform.claude.com/data-controls/retention) is where you change a workspace's 30-day retention setting. An organization with Legacy zero data retention (Legacy ZDR) can turn that setting on while its Enterprise Frontier Safeguards (beta) application is pending, because Covered Models, the models that require data retention, work only with retention unless the organization already has an exemption. Anthropic retains prompts and responses in such a workspace. Approval leaves the setting on, and it remains until you change it on this page.